A nonprofit's grant-tracking tool stores one claude.ai project ID per grant and labels that project with the grant's code. Staff now plan to upgrade their chat-bundling projects to the newer single-conversation kind, and the developer assumes the stored IDs will still point to where work happens.

They won't. After a classic project is upgraded to the new projects experience, new work runs in the upgraded project, which has its own ID. Classic IDs start with `claude_proj_`; IDs in the new experience start with `chan_` and can be copied from the claude.ai URL after `/project/` and before any question mark.

An integration built on Claude Enterprise project tags (beta Admin API) has to plan for this. Record the upgraded project's ID and check its tags before work begins there, since a tag counts in reports only from when it is set.